**`event read limit` in the startup log**

`event read limit` labels a line that a self-hosted Claude Managed Agents server writes to its startup log. The line shows the value in effect for `limits.max_event_read_bytes`, the most bytes of one thread's events that the server reads into memory. It is useful because the setting's default, `0`, names no size and depends on the container's memory limit. Under that default, a 6 GiB memory limit gives 1 GiB and a 10 GiB memory limit gives 2 GiB.